In a climate research group, a developer maintains an assistant that patches simulation scripts. Researchers still run each patched script by hand in a terminal, and they'd like one assistant that can change a file and then execute it.

Claude Platform allows the text editor tool, which views and modifies text files, to be used alongside other Claude tools. One candidate is the bash tool, which runs shell commands with Claude. Both are provided in the same Messages API request.

Two checks come with combining tools. First, the developer matches each tool's version to the model in use. Second, the developer counts the additional token usage of every tool in the request, not only the editor's. The editor's share with `text_editor_20250728` is 974 input tokens on Claude 4.7 and later models and Claude Mythos Preview, or 745 on Claude 4.6 and earlier models.